**Q: I've checked the model, effort level, context usage and my CLAUDE.md in Claude Code. Everything looks right, yet the output is still worse than it should be. How do I get this in front of Anthropic?**

Run `/feedback` in the session and describe two things: what you expected, and what you actually got. A report sent this way carries the conversation transcript with it, and that is the fastest route for Anthropic to diagnose a real regression.

Sending to Anthropic requires authentication. On third-party providers such as Amazon Bedrock, Google Cloud's Agent Platform and Microsoft Foundry, or with no Anthropic credentials configured, `/feedback` saves a local archive that you can pass to your Anthropic account representative.